Three credentials from the `../openshell` demo are kept apart in the openshell-policy quickstart of the claude-quickstarts repository. Inside an OpenShell sandbox, the workload has nothing but the token for its own session. On the sandbox host sits the environment key, which stays there. Creating agents and sessions takes the operator's own credential, which the reviewer service uses only for `claude` mode or for sending interrupts, the latter also being why `stop` and `resume` use it. The dispatcher runs without that credential, since `start.sh` drops it.